**Decision guide: does Vm Disk Cleanup fit the problem?**

Four questions help match a storage problem against what the Claude marketplace listing for the Vm Disk Cleanup plugin says it does.

**1. Is the problem a full disk, or the risk of one?** The listing opens with the words "Prevent and recover from disk-full errors", so it claims to cover both a disk that has already run out of space and one that has not yet done so.

**2. Where is the work running?** The plugin is described as serving Cowork session VMs (virtual machines) and Claude Code environments. Those are the two settings its listing names.

**3. What is taking up the space?** By the listing's account, the cleanup targets caches, temp files, build artifacts and node_modules, the directory where a Node.js project keeps its installed packages. A disk crowded with leftover build output and temporary files matches that description. The listing adds that the clearing is done as a phased cleanup.

**4. What comes with the plugin?** It includes one skill, vm-cleanup, and that skill is the only item its listing shows as included.

When the answers point to a full or filling disk in a Cowork session VM or a Claude Code environment, and the space is going to those four kinds of files, the situation is the one the plugin is described as handling. Its page, claude.com/marketplace/plugins/vm-disk-cleanup, carries an "Add to Claude" link.